**Can our gateway put urgent MCP tool calls ahead of others without reading the JSON body?**

Yes, with the design in SEP-2243, the Final Model Context Protocol proposal (created 2026-02-04) on HTTP headers for the Streamable HTTP transport. The server marks a parameter in the tool's `inputSchema` with `x-mcp-header`, and clients copy its value into a header. The proposal's `generate_report` tool defines this string property:

```json
"priority": {
  "type": "string",
  "description": "Request priority: low, normal, or high",
  "x-mcp-header": "Priority"
}
```

A `tools/call` with `"priority": "high"` then carries these headers:

```http
Mcp-Method: tools/call
Mcp-Name: generate_report
Mcp-Param-Priority: high
```

Your infrastructure can prioritize on `Mcp-Param-Priority`. The SEP records the design as accepted, so check the current MCP specification for later changes.